The process in the `sim_finalize` prompt of the Clinical Trial Forecast skill (anthropics/life-sciences) tells Claude to use `bg.py` to run in the background any model run that may take over 4 minutes. It also sets two checks ahead of writing `finalize_log.txt`: every parameter id in `params.json` must appear in `parameter_metadata.json` (checked with grep), and the ids in every stage's `params_used`, a field of the `flow.json` architecture file, must exist.